Marek runs the platform team's servers, and three developers have told him that Claude Code keeps asking whether they trust the company server they sign in through, even though they said yes that morning. That server is a Claude apps gateway, which Marek deploys as several replicas, meaning identical copies of the gateway container behind one address.

A trust prompt that keeps returning means that the gateway's TLS certificate is rotating per replica or per request, so Claude Code keeps meeting a different certificate. Marek has two ways to stop it. He can put a stable certificate at the ingress, the entry point in front of the replicas. Or he can terminate TLS once and run the replicas over plain HTTP internally. Either way, developers connecting with Claude Code receive the same certificate each time.